Reviews at PayPal that used to run for hours came to need only a fraction of that time, the case study "Scaling AI for over 12K employees" reported. Data once scattered over multiple siloed tools was brought together, and review efficiency went up. These changes, in merchant underwriting, compliance review, and deal cycles, were credited to Claude.